A property manager is planning what his agent should remember: a growing log of tenant repair requests, plus a fixed house style guide for letters. He wonders how much he can keep and whether the agent might overwrite the guide.

In Claude Managed Agents, both belong in memory stores, which hold information across runs. The limits are 100kB per memory, 10,000 memories per store and 8 stores per session, so two stores fit comfortably.

Access is `read_write` by default, which lets the agent update a store across runs. That is the usual choice for state that accumulates, such as the repair log. The `read_only` setting is meant only for reference material the agent shouldn't modify, such as the style guide. He sets the mode in the `access` field of each store's entry in the `resources` array.